**A small feature can call for a fresh look**

A roadmap item lets users refine a generated summary by prompting. Another displays Claude's output in a panel that previously held only your own data. Others introduce a custom instructions field, a chat box or an API, or take in a new content type like file uploads or links. Each one changes what customers can enter or see, and each requires the same step before it is made: classify the Claude Platform offering again as promptable (open-ended instructions and output) or non-promptable (either or both reliably limited).